**How to Add Prompt Caching to an Agent on the Claude API**

An agent loop sends the same tools, system prompt and conversation history with every call, and the model has to reprocess all of it before producing output. Prompt caching stores what the model has already seen so later calls don't reprocess it. Use it to cut time to first token (TTFT), the delay before any response shows.

1. **Identify the prefix.** The prefix is the part at the start of the prompt that repeats from call to call. It includes the tools, the system prompt and prior messages. It ends at a cache breakpoint, the marker for how much of the prompt to cache.

2. **Start with automatic caching.** Add a single top-level `cache_control` to the request. This is the simplest setup, because the breakpoint is placed for you.

3. **Switch to explicit breakpoints for more control.** You can place up to four yourself, each marking the end of a prefix that can be cached. In Python, a breakpoint on the system prompt looks like this:

```python
system = [{"type": "text", "text": prompt, "cache_control": {"type": "ephemeral"}}]
```

4. **Match breakpoints to rates of change.** Parts of a prompt change at different rates, and several breakpoints let you separate them. If a later part changes, calls can still read the earlier parts from the cache.

5. **Confirm the read.** On a call that repeats the prefix, `usage.cache_read_input_tokens` shows whether the cache was read.

Expect TTFT savings to grow with the size of the prefix and the number of calls that reuse it.